# Three lockfile problems in the claude-quickstarts Slack bridge, compared

In the Slack × Claude Managed Agents bridge, `ant apply agents environments` (run after `ant auth login` or exporting `ANTHROPIC_API_KEY`) creates the agent and the environment. It records their IDs in `claude-lock.json`, the lockfile that the bridge reads at startup, so the IDs need no entry in `.env`. Three failures relate to that step.

| Symptom | Cause | Fix |
|---|---|---|
| `FATAL: no agent or environment ID` | No `claude-lock.json` beside `package.json`, because the command has not run here or ran in another directory; or it stopped partway and one ID is missing | Run it again from the bridge directory and read its error |
| `ant apply` fails with 409 on the environment | `quickstart-slack-assistant-env` already exists in the workspace | Rename the environment or reuse the existing one |
| Bot answers with an old prompt or model | No lockfile entry, so an ID from `.env` or `.env.local` is in use | Run `ant apply agents environments` here, or delete the stale lines |

The 409 occurs because environment names are unique per workspace. The usual origin is an earlier run of the quickstart's old `agents/setup.sh`. Since the environment is created first, the agent is not created either, and `ant apply` cannot adopt an existing resource. To rename, change `name` in `environments/slack-assistant.yaml` and run `ant apply agents environments` again. To reuse, delete that file, set the existing environment's ID as `CLAUDE_ENVIRONMENT_ID` in `.env`, and run `ant apply agents`.

For the stale bot, read the `Using agent ... (from ...)` line printed at startup. `from CLAUDE_AGENT_ID` identifies the env-file case. Bun loads both `.env` and `.env.local`, and an older setup of the bridge wrote IDs there.